**`authorization_servers` and `resource` in MCP server metadata**

`authorization_servers` and `resource` are the fields an MCP server's owner fills in for workload authorization grants, the JWTs a self-hosted Claude Managed Agents deployment trades for access tokens. `resource` is set to the URL that agents call, and `authorization_servers` includes the authorization server's exact issuer URL. Both belong to RFC 9728 metadata, which is served with no redirect at the well-known address and at any `resource_metadata` address in the server's `401`.